A user planning to delete or close a Claude account, and wanting to keep artifacts they built, needs to save each one beforehand. After deletion or closure, artifact links no longer open. Waiting for the export emailed at the closing of a personal account does not solve this: it holds no artifact copies, and any links it happens to list are not dependable.